**Q: How do I tag a person or point to a channel in raw Slack markup?**

Both kinds of mention place an ID inside angle brackets. In mrkdwn, Slack's own markup syntax, a user mention puts `@` before the user ID, and a channel mention puts `#` before the channel ID. The slack-messaging skill from the partner-built Slack plugin in the anthropics/knowledge-work-plugins repository shows the user form first and the channel form second:

```
<@U123456>
<#C123456>
```

The values `U123456` and `C123456` are examples only. A real message needs the actual ID of the user or channel being mentioned in their place.